At most 16 Microsoft Purview sensitivity labels are listed for a file in a Compliance API response. The list may also hold fewer labels than the file has, or none at all, so a parser has to handle an empty `labels` array and should not treat the array as complete. This describes the case in which `purview_sensitivity_labels` has `"type": "found"`, the value used when `labels` holds what Anthropic found in the file. The field belongs to the sensitivity label beta for Claude Enterprise organizations.